A football match recap credited a goal to the wrong player. The sports app's developer knows that the statistics helper produced the line, yet the main feed reveals little more than the helper starting and finishing.

That feed is the primary thread of a Claude Managed Agents (beta) session. Critical events from other threads are proxied to it, including blocking ones such as tool permission requests, but it is a condensed view. An individual agent's reasoning and tool calls are examined in its session thread.

Each session thread has an event stream at `/v1/sessions/{session_id}/threads/{thread_id}/stream` for watching live. Since this mistake has already happened and a thread's stream does not replay earlier events, listing is the right tool. In Python:

```python
for event in client.beta.sessions.threads.events.list(
    thread.id,
    session_id=session.id,
):
    print(f"[{event.type}] {event.processed_at}")
```